An agent with an enabled advisor can look up its agents in Claude Managed Agents (beta) and find no entry for that model. Nothing is misconfigured. The advisor, which gives the session's primary thread mid-turn guidance, falls outside the subagent category, so the tools meant for subagents pass it by. The one that lists agents, `list_agents`, omits it. The one that messages a subagent again after delegation, `send_to_agent`, has no route to it. This concerns platforms other than Amazon Bedrock, which has no advisor models.